In a vineyard's harvest-log assistant, the Go code uses `-1` as a private marker for "leave this number out" and strips those values before each Claude API call, because a plain `0` is ambiguous.

The Anthropic Go SDK already separates the two cases. Most optional primitive request fields have the type `param.Opt[T]`, which knows whether it was set. A field that is never touched stays out of the request. A field assigned through a constructor such as `anthropic.String(string)` or `anthropic.Int(int64)` is sent, and that includes `anthropic.Int(0)`. The marker and the stripping step can be deleted. These types are illustrative:

```go
p := anthropic.ExampleParams{
	ID:   "id_xxx",
	Name: anthropic.String("..."), // set, so sent
	Point: anthropic.Point{
		X: 0,
		Y: anthropic.Int(1), // set, so sent as 1
	},
}
```